**Automatic suggestions and diagnostics on Kotlin files in Claude Code**

Code suggestions, error diagnostics and refactoring capabilities can be available during Kotlin development in Claude Code through a plugin that switches on by itself when Kotlin files are being worked on. That automatic activation depends on one earlier step, installing its CLI (Java 17 or later required):

```
brew install JetBrains/utils/kotlin-lsp
```

The marketplace plugin that behaves this way is Kotlin LSP.